An organization with HIPAA readiness turned on, or one that isn't for internal use, cannot rely on the exemption route to run Covered Models under Legacy zero data retention (Legacy ZDR). Covered Models are the ones that require data retention. Both exclusions are limits of the data retention exemption on Claude Platform. Cyber Verification Program requests are also left uncovered whenever the exemption's origin is the beta Enterprise Frontier Safeguards application.